An empty `allowedEgressHosts` list, combined with the web tools listed in `disabledBuiltinTools`, closes most outbound access in Claude Desktop on third-party (3P). Commands in the agent's sandboxed shell then reach no host except those that a plugin declares for its command-line tool. The limit doesn't hold in Code sessions where Claude Code's sandbox doesn't run, such as on Windows: shell commands there can reach any host the network allows. The agent keeps the ability to read and write local files, run code against them, and call provisioned MCP servers.